**Should I just put `import httpx2 as httpx` at the top of every file that had `import httpx` and call the anthropic 1.x upgrade done?**

Decide file by file. The `anthropic` Python SDK 1.x needs its HTTP objects to come from `httpx2`, the maintained fork of `httpx`, and the right import depends on what a module does with `httpx`.

Where a module uses it only for the SDK, the alias is the entire edit:

```python
import httpx2 as httpx
```

Where the module also talks to other services through `httpx`, a billing API for example, import both libraries and change only the objects bound for the SDK:

```python
import httpx
import httpx2
from anthropic import Anthropic

billing = httpx.Client()
client = Anthropic(timeout=httpx2.Timeout(60.0, connect=5.0))
```

Code that calls other services and never touches the SDK stays as it is.